`thinking`, `redacted_thinking` and `connector_text` blocks from earlier turns stay in place when a Claude API request is retried with a fallback credit token. Fallback credit is the beta feature in which a refusal returns a token that a retry on a fallback model redeems. Don't remove these blocks from the conversation, because the API handles them.